One field in a deploy form looks optional, so an admin at a garden-center chain plans to skip it. The chain uses Claude through an inventory-software vendor and is setting up its own Amazon S3 bucket for Enterprise Frontier Safeguards (EFS).

The field is `UserProfileId`, and it decides the external ID that Anthropic must present. The ingest, read, maintenance, media-erasure and verify roles of a stack all require one shared `sts:ExternalId`:

- with a profile ID: `anthropic-efs:<OrganizationId>:<UserProfileId>`
- with the field empty: `anthropic-efs:<OrganizationId>`

Left empty, the roles accept calls that Anthropic makes for the vendor's whole organization, which can include the vendor's other customers. The chain should get its ID, which starts with `uprof_`, from the vendor and not deploy without it. Changing `UserProfileId` later cuts off Anthropic's access to that bucket.